A pension fund has sent a long list of questions about a manager's operations, in its own format, and a junior associate at the manager has to fill it in without improvising any wording.

Anthropic's guide "The AI investment firm" describes this use case as drafting questionnaires from a governed answer bank. Claude drafts each answer to due-diligence questionnaires and requests for proposal directly into the allocator's template, the allocator here being the pension fund. The answers come from approved language and prior responses, and Claude cites a source for each one, so the associate can see where the wording came from. Some questions will have no approved answer. According to the guide, Claude routes any such question to subject-matter experts. The associate ends up with sourced drafts for the covered questions, while the remaining ones go to the experts.